**Q: I teach Illustrative Mathematics and don't have the PDF handy. I figure I have to upload it before Anthropic's k12-lesson-differentiation skill can tier it, right?**

No, naming it is enough. The k12-lesson-differentiation skill has a case called Scenario B3, for a teacher who names a curriculum lesson by position or title, such as "IM Grade 6, Unit 2, Lesson 3" or "the OpenSciEd lesson on ecosystem dynamics". Step 1 (identifying the source lesson) then counts as complete, and Claude is directed straight to Step 2, where the `find_curriculum_lessons` tool retrieves the lesson materials. The skill explicitly tells Claude not to ask you to upload or link the lesson. Scenario B3 covers math or science only, so it does not apply to ELA or social studies lessons.